**Memory Management checks in performance-optimization.md**

The `performance-optimization.md` file, an example Claude Code custom slash command (a saved markdown prompt) in Anthropic's guide to CLAUDE.md files, has a Memory Management heading with five problems for Claude to look for. They cover leaks, loading whole datasets, object creation inside loops, needlessly retained structures and garbage collection:

```markdown
### Memory Management
- Memory leaks or retained references
- Loading entire datasets when streaming is possible
- Excessive object instantiation in loops
- Large data structures kept in memory unnecessarily
- Missing garbage collection opportunities
```